Food, health, money and business are jobs that even a billionaire would not give to a single person. Aaron Dignan used that comparison, in an interview with Anthropic, to argue against the idea of one AI agent that does everything. He expects people eventually to hire a handful of agents, each specialized for a major role in their life. Dignan is VP of Product & AI at Rocket Money, which builds the financial assistant Rowan on Claude, and he presented this as the company's hypothesis.